# Review: a Claude Code rule meant to block VS Code diagnostics

**Submitted change.** A teammate wants Claude Code to stop reading VS Code's errors and warnings and proposes this for `~/.claude/settings.json`:

```json
{
  "permissions": {
    "deny": [
      "mcp__ide__getDiagnostics"
    ]
  }
}
```

**Comment 1: the rule covers only the CLI.** Claude uses one diagnostics tool in the Claude Code CLI and a different one in the VS Code extension's chat panel. The CLI's is `mcp__ide__getDiagnostics`. The chat panel's is `mcp__claude-vscode__getDiagnostics`, which requires Claude Code v2.1.285 or later. A hook or permission rule has to name both to reach both places:

```json
{
  "permissions": {
    "deny": [
      "mcp__ide__getDiagnostics",
      "mcp__claude-vscode__getDiagnostics"
    ]
  }
}
```

**Comment 2: don't judge by `/mcp`.** The author noted that `/mcp` lists no server called `ide`. That is expected. The VS Code extension runs `ide` as a local MCP server for the CLI to connect through, nobody configures it by hand, and so `/mcp` hides it. If the organization allowlists MCP tools with a `PreToolUse` hook, that hook needs to account for this server's tools regardless.

**Comment 3: what allowlisting the notebook tool means.** The same server offers `mcp__ide__executeCode`, which runs Python in the active Jupyter notebook's kernel. Putting it on the hook's allowlist does not grant unattended execution. The entry lets Claude propose running a cell. The actual run depends on a Quick Pick confirmation menu inside VS Code, and that confirmation is independent of `PreToolUse` hooks.